Before his research team adds anything new to Claude, Kenji, who handles their tooling, writes down exactly which callable functions come with it so that colleagues recognize the names when they appear. This week the request is for the UserTesting plugin, which connects UserTesting to an AI workflow for building and launching tests and accessing customer insights.

The plugin's Claude marketplace listing shows ten tools:

```
ut___accounts
ut___audiences
ut___check_approval_status
ut___create_test
ut___launch_test
ut___test
ut___test_plan
ut___test_summary
ut___workspaces
x_amz_bedrock_agentcore_search
```

Nine of the names begin with the prefix `ut___`, written with three underscores, and four of those nine (`ut___create_test`, `ut___launch_test`, `ut___test_plan`, `ut___test_summary`) pair the word "test" with another word. The tenth, `x_amz_bedrock_agentcore_search`, is the only one without that prefix. Kenji copies all ten names exactly as written into his team's notes.